**Governance posture settings for Claude skills**

A governance posture is an organization's stance on how freely Claude skills move between people and teams. It is not one switch. Three org-level settings in Organization settings > Plugins & skills (Policy tab) define it:

- **User-created skills:** whether users can build their own skills.
- **Skill sharing:** whether users can hand a skill or plugin they made to a teammate.
- **Publishing:** whether users can publish to the org library.

Plugin group access, which decides which groups see or auto-install each plugin, completes the posture.